**MCP servers in `/mcp` that come from claude.ai**

Running `/mcp` in Claude Code can show MCP servers that you never configured locally. This happens when you sign in with a claude.ai account that has MCP servers added to it, and they are listed alongside your locally added ones. Such account-level servers are called connectors. They may also be provisioned by your organization, which is able to set controls on them tool by tool.